Samira, an IT consultant, supports three clients who use Claude and gets the same question from each: do we have to switch something on before Claude can browse from the desktop app?

The feature is Claude's built-in browser, and its starting state depends on the organization. On Team plans it is on by default. On Enterprise plans it is on by default unless the organization has turned it off. In organizations that have enabled HIPAA, it stays off until an owner turns it on in **Organization settings > Capabilities**; the support article "Unified Claude coverage for HIPAA customers" shows whether a configuration includes it. Samira therefore tells her Team client that it starts on, and asks each Enterprise client whether anyone disabled it earlier and whether HIPAA is enabled.